**If we follow the Claude Academy grant workflow, does Claude just produce the finished report for us to send to the funder?**

No. In "Find funders and report on grants with Claude for Nonprofits," what Claude produces is research or a first draft, and a person checks it before it is used. Every step follows that same pattern. You ask Claude for research or a first draft based on your organization's own documents, then you review the result before you use it. That applies both when looking for funders and when drafting the grant report, so plan time for your review at each step.